Two checkers have rejected a number theory proof that a high school competitor believes is sound, and she wants to know whether that settles it. She is running the math-olympiad Claude Code plugin (anthropics/claude-plugins-official) on Haiku.

Under the Haiku defaults in `model_tier_defaults.md`, two rejections are not enough. The vote budget is 7 verifiers, each of which sees only the clean proof and never the reasoning trace. The decision needs 5 confirms or 3 refutes, and the pigeonhole exit stops the voting once the outcome is decided. The refute threshold of 3 is deliberately higher than Sonnet's 2. The file's reason is that Haiku verifiers are individually noisier, and it states the aim bluntly: "don't let 2 confused Haikus kill a correct proof." Her proof would fall only if a third verifier refuted it.